A platform engineer's project spans a server repository and a web repository with different build commands. She also has a team decision to record: the old endpoint is retired after the migration. She is unsure where each piece of information should go.

In Claude Code Projects (public beta), each cloud thread reads the `CLAUDE.md` files in the project's repositories when it starts. `CLAUDE.md` is where instructions about one repository belong, so each set of build commands goes in its own repository's file.

The endpoint decision concerns the whole project, so it belongs in project memory, the notes Claude keeps about the project. She asks Claude to remember it, which needs memory on in claude.ai.

The repository must be part of the project. If a thread adds one to itself partway through a task, that repository's `CLAUDE.md` wasn't there when the thread started.